A support lead at a software company is reading through the limits placed on one integration's tools. Some tools have a limit listed under their own name, others have none, and one line is labeled only with an asterisk. She wonders what governs the unlisted tools and who decided the limits.

In the beta Connectors API on the Claude Platform, the `BetaConnectorToolPolicy` object describes such a limit. It is the most that members may allow for one tool, and an owner sets it. The policy works as a ceiling on what members can permit.

The asterisk is the `*` entry, which applies to tools without their own entry. To find the limit for a given tool, she looks for that tool's entry first, and where there is none, she reads the `*` entry.